Devon shares a two-bedroom flat with three other students, and the walls are thin. During a late conversation with Claude about how badly the term was going, a banner with support resources appeared. He wanted to use it, but talking out loud on the phone with roommates next door felt impossible.

Many of the crisis helplines that Claude surfaces offer text and online chat in addition to traditional phone support. Devon can check which channels a helpline has and pick the one that feels most comfortable. There is also an optional safety plan, a digital tool provided by the nonprofit Koko, which he can use as well. A safety plan is a short personal guide for getting through hard moments. It doesn't replace crisis support, so anyone in crisis right now should contact a helpline.